**How can a list endpoint return 404? There's no ID in the URL.**

*`GET /v1/compliance/activities` on the Compliance API gives me `Not found`. I thought a 404 always meant a deleted record.*

A bare `Not found` says nothing about any record. The Compliance API sends it when a request carries no credential that it accepts, meaning no key or a key of the wrong type. The response has status 404, type `not_found_error` and message `Not found`, exactly what you would get for a path that does not exist.

Because the body is unrelated to the endpoint or to a resource ID, list endpoints like the Activity Feed call you made can return it as well. The status, type and message alone cannot tell you whether the credential or the path is at fault, so check both.